**Automatic caching in the Python SDK: the basic call**

`cache_control={"type": "ephemeral"}`, passed directly to `client.messages.create()`, turns on automatic prompt caching for a Messages API conversation. The example below uses Claude Opus 5.5, with `messages` holding the conversation so far. Printing `response.usage` reveals how many tokens were read from the cache, written to it, or left uncached. The same field belongs in every request of the conversation.

```python
import anthropic

client = anthropic.Anthropic()

response = client.messages.create(
    model="claude-opus-5-5",
    max_tokens=4096,
    cache_control={"type": "ephemeral"},  # turns on automatic caching
    system="You are a helpful assistant that remembers our conversation.",
    messages=messages,
)
print(response.usage)
```